Rafael's server labels incoming support tickets by asking the client's model for a category. A quick, cheap model would do, and so far he has been writing "please use something fast" in the system prompt.

The Model Context Protocol (MCP) has a structured place for this wish. `ModelPreferences`, sent as `modelPreferences` in the parameters of a `sampling/createMessage` request, holds the server's preferences for model selection. It exists because models trade speed, capability and cost against each other, so a server can state priorities along several dimensions. All four fields are optional:

```ts
interface ModelPreferences {
  hints?: ModelHint[];
  costPriority?: number;
  speedPriority?: number;
  intelligencePriority?: number;
}
```

Rafael can set high values for `speedPriority` and `costPriority` on their 0-to-1 scale. The client may ignore them. `ModelPreferences` is deprecated as of protocol version 2026-07-28 (SEP-2577) and remains for at least twelve months.